Every morning Noor, who sells office coffee service to local firms, wonders whom to phone first and when she can fit the calls in. The `/call-list` command in Anthropic's Small Business plugin addresses that, and its gate to start is one connector: HubSpot.

Other connectors each add a layer. Mail, meaning Gmail or Microsoft 365, brings in email context. Google Calendar adds the calendar blocks. Apollo or Clay adds company fit; that layer is metered, and Noor is asked about it once.

With only HubSpot linked, Noor can already run `/call-list`. If she wants time set aside for the calls, Google Calendar is the connector to add next, and connecting her Gmail brings the email history into the list.